**Q: Bumping `@zoom/appssdk`. What should I do besides changing the number?**

The migration guide in the zoom-apps-sdk skill of the Zoom plugin for Claude gives an eight-step checklist for upgrading the Zoom Apps SDK:

1. Update `@zoom/appssdk` in package.json.
2. Run `npm install`.
3. Check the changelog for breaking changes.
4. Test all capabilities in the Zoom client.
5. Verify that `getSupportedJsApis()`, which reports the APIs available in the client, includes the APIs your app uses.
6. Test in both the meeting context and the main client context.
7. Test that the browser preview fallback still works.
8. Update the `version` parameter in `config()` if needed; it states the SDK API version, not the NPM package version.